**Q: If I turn on the memory tool, my later sessions will never need to re-read the original documents, right?**

Not guaranteed. The value of the Claude API's memory tool (`memory_20250818`) depends on the agent's judgment about what to write to `/memories`. Comprehensive notes let a later session skip documents that were already covered. Sparse or poorly organized notes send it back to re-read those documents.

The Claude Cookbook context engineering tutorial (March 20, 2026) shows the good case: the first session's notes on four organisms were thorough, so the follow-up skipped those four reviews. You can steer note quality with a system-prompt instruction such as "save comparative findings and key figures, not raw document contents," or by asking the agent to keep the folder up-to-date, coherent and organized.